To keep thinking valid when it was produced during the writing of a summary, do not let another turn go out on the old history once the block has arrived. Open each turn by asking whether the summary request has finished. If it has, substitute the block first and only then send that turn's request. Following this order puts the swapped history on the first request after arrival, which is the timing rule of background compaction, a beta feature of the Claude API.